# Worked example: keeping Claude Code telemetry after adding a self-hosted Agent Proxy

A platform team moves its self-hosted Claude Code sessions behind the self-hosted Agent Proxy, a public beta proxy that checks each session's requests with Anthropic before forwarding them. The team's sessions had been exporting telemetry with the `grpc` protocol, and the export now fails, because gRPC clients don't work through the proxy. The same limit affects some Google Cloud client libraries, which should use a REST transport where one is available. WebSockets to any host other than the Anthropic API fail as well.

**Step 1: change the protocol and endpoint.** The team sets two variables, with the collector's HTTP endpoint as the destination:

```bash
OTEL_EXPORTER_OTLP_PROTOCOL=http/protobuf
OTEL_EXPORTER_OTLP_ENDPOINT=<your collector's HTTP endpoint>
```

**Step 2: allow the collector.** In a Claude Tag bundle, a named set of access such as connectors and allowed domains, the team allows `POST` to the collector's host and port.

**Step 3: make the bundle apply.** A session can use a bundle only where that bundle applies. The team goes to **Organization settings > Claude Tag** on claude.ai, opens the bundle from the **Bundles** tab under **Claude's access**, and sets the switches under **Where it applies** so that they cover the sessions in question.

**Step 4: pick the right view of model calls.** The team also uses OpenTelemetry tracing for the Claude API. Those traces can miss model calls that come from sessions behind the proxy, so for these sessions the team relies on Claude Code monitoring.